A front-end developer is stuck on one label at the bottom of a form and does not remember any slash commands. He simply types to Claude, "what should this button say?"

With Anthropic's Design plugin (from the anthropics/knowledge-work-plugins repository) installed, that sentence is one of the triggers for its ux-copy skill, which writes and reviews interface text. The skill's description lists three example phrases: "write copy for", "what should this button say?" and "review this error message".

The description also names four activities that call for it: naming a CTA (a call to action, such as a button label), wording a confirmation dialog, filling an empty state, and writing onboarding text. So if the same developer later asks how to word the pop-up shown before a record is removed, he is wording a confirmation dialog, and ux-copy applies again.